**Self-test cards: recognizing a Claude Enterprise MCP tunnel and its release**

Cover each answer, respond from memory, then check.

**Card 1.** Name the published parts of the tunnel stack.
There are three: `tunnel` is the Helm chart, `tunnel-gateway` is the proxy image, and `tunnel-client` is the tunnel client image. Every release gives a version and a `sha256` digest for each part.

**Card 2.** A stack was installed with `helm`. Which command tells you its release?
Run `helm list -n mcp-tunnel`. It displays the chart version, and releases are listed under that number.

**Card 3.** The stack runs on Docker Compose instead. Where do you look?
Open the `.env` file in the deployment directory. The image digests in it are what you match against the digests published for each release.

**Card 4.** A tunnel's page in claude.ai has no **Beta** badge, but it also lacks a **Connect tokens** section. What kind of tunnel is it?
It is a research preview tunnel. A missing **Connect tokens** section is one of three signs, and any one of them is enough. The other two are a **Beta** badge and the label **Beta token**.

**Card 5.** What should the owner of that tunnel read first?
The owner should start with "Upgrading from research preview".

**Card 6.** Did release 3.0.0 include images for an Arm-based Linux host?
It did for `linux/arm64`. The release of December 15, 2026 offered `tunnel-gateway` `v1.0.0` and `tunnel-client` `v0.4.9` for that platform and for `linux/amd64`.